# Reply to a colleague: why the Bedrock logs never show the stop reason

You asked why searching our Amazon Bedrock logs for `schema_enforcement_failed` finds nothing. That value is the stop reason that models later than Claude 5.5 can return when a structured output doesn't match its schema, and not every route reports it under that name.

On a plain Claude API call, it isn't treated as an error. The status code is 200 and the value sits in `stop_reason`, or in the `message_delta` event when streaming. Don't look in `stop_details`, which is `null`: `nil` in the Ruby SDK, `Optional.empty()` in Java and `None` in Python.

Amazon Bedrock turns the same failure into an error. A request gets a 400, and for JSON outputs its message says "the response could not be completed to match the schema." A stream ends with an error that might not give the reason.

Our other two routes use different values as well. In batch results, the result type is `succeeded`. Through OpenAI SDK compatibility, `finish_reason` is `length`, the value that also appears at the token limit. Message threads have their own differences too.

To see the real stop reason once, send a short prompt on the Claude API to a model that returns it, with this raw JSON schema:

```json
{
  "type": "object",
  "properties": {
    "next": { "$ref": "#" }
  },
  "required": ["next"],
  "additionalProperties": false
}
```

Set `max_tokens` to 1,024 or more (`maxTokens` in Java), or the request can stop at that limit first. Please keep the schema out of production code. Recursive schemas aren't supported, and although the API accepts this one, it is meant for this test alone.